The limit of 25 child threads in Claude Managed Agents (beta) has an exemption for one kind of thread. Code that walks a session's thread list can pick that kind out by its `agent` value, which has the form `{"type": "advisor", "model": ...}` and names the model the developer configured. Its `parent_thread_id` points to the session's primary thread. These are advisor threads, in which an advisor model answers the primary thread's request for strategic guidance. They are visible in the thread list even though they are exempt from the limit. Amazon Bedrock is the one platform without advisor models.